A tester on a language-tutoring app captured a real Claude Managed Agents notification at nine in the morning, body and headers included. After lunch she sends the identical request to the staging server, which answers 400. The secret is unchanged, and the same bytes passed verification earlier.

Age explains the failure. `client.beta.webhooks.unwrap()`, the Anthropic SDK method that verifies Managed Agents webhooks, checks freshness along with authenticity. Besides validating the HMAC signature, it rejects payloads more than roughly 5 minutes old. A Python handler that wraps the call in `try`/`except` and returns `"invalid signature", 400` gives a stale payload the same answer as a forged one.

A recording that is hours old therefore cannot test the verification path, so she needs a fresh delivery. In production, call `unwrap()` as the request arrives, with the raw body and untouched headers.